**`ANTHROPIC_OPEN_TELEMETRY_PROPAGATION=false`**

`ANTHROPIC_OPEN_TELEMETRY_PROPAGATION=false` turns off the Anthropic SDK's `propagation` option, which is on by default. The SDK then sends its requests without adding OpenTelemetry trace context and baggage headers, but it keeps emitting spans. A typical reason is that your HTTP client instrumentation sends those headers already. Go names the option `option.WithOpenTelemetryPropagation()` and Rust names it `OpenTelemetry::propagation()`. Every Anthropic SDK offers it except C#.

```bash
export ANTHROPIC_OPEN_TELEMETRY_PROPAGATION=false
```